How does a developer decide what JSON comes back from Claude? They describe the desired shape in a JSON schema and send the schema along with the request to the Claude API. The reply then conforms to what the schema lays out, for instance an object holding a customer name and a total amount. Claude Platform calls this capability structured outputs, and it is a stable feature available on supported models such as `claude-opus-5-6`.